When an Enterprise Frontier Safeguards (EFS) CloudFormation stack is redeployed, a value written in the template file does not replace the old value of a parameter that the command leaves out. An update therefore repeats the deploy command together with `--parameter-overrides`. Three parameters are dangerous to touch on a stack already in place, since Anthropic loses access to the bucket if they change: `OrganizationId`, `UserProfileId` and `BucketName`.